The Zoho Analytics MCP connector can do three things with data and analytics resources, according to its Claude marketplace listing, Zoho Analytics Cloud: it can query them, analyze them and manage them. The listing attaches a condition to these abilities, which is that the connector has the required permissions. It is a connector through which AI assistants interact with business data using natural language.